A request that never opted in, a first turn with no earlier message to compare, and a later turn whose prompt stayed the same up to the last breakpoint all look identical in a Claude API response. Not opting in means leaving out the `diagnostics` object, and a first turn is one that sends `"previous_message_id": null`. Only the third case involves an actual comparison by cache diagnostics, the tool for explaining prompt cache misses. For all three, the response's `diagnostics` field comes back as `null`.